**What's a CCU? The term came up while I was setting up Claude in Microsoft Foundry, and it sounds like a credit pack.**

CCU stands for Claude Consumption Unit, the unit in which Claude usage on Microsoft Foundry is denominated. It measures what you used. CCUs are not prepaid credits: you hold no CCU balance and make no CCU commitment.

The charges go through the Azure Marketplace and land on your Azure bill, metered hourly and invoiced monthly in arrears. For the price of a CCU, the conversion mechanics, and per-model token rates, see the Claude in Microsoft Foundry pricing section of Anthropic's pricing page.